`write:rbac_groups` (create, rename, and delete groups; add and remove group members) and `read:rbac_groups` (read groups and their members) operate on objects that sit above a single organization. In Claude Enterprise, a group belongs to the parent organization and is shared by that parent's linked organizations. An Enterprise Admin API key with either scope can therefore reach past the organization where it was created.